If cell cycle effects confound the biological signal in a single-cell RNA-seq dataset, the phase of the cycle can be regressed out or accounted for once cells have been scored. The step that makes this possible is cell cycle scoring, done with scanpy's `score_genes_cell_cycle`. The single-cell-rna-qc skill in the bio-research plugin of Anthropic's knowledge-work-plugins repository recommends it for that situation in its guidelines, while keeping it outside its own quality control workflow.